"Top performer" can mean the product with the most total revenue, the best profit margin, the highest sales velocity (the speed at which it sells), or some mix of these. The choice goes to the business owner, whom Claude asks before the sales analysis starts. Claude also asks, "Do you have seasonality patterns in mind?" and relies on industry benchmarks for the category when the answer is no. Both questions come from the content-strategy skill in Anthropic's Small Business plugin.